`unSubscribe` is the `IZoomVideoSDKRawDataPipe` method that the Zoom plugin's example calls to stop receiving raw screen-share frames from the Zoom Video SDK. The example fetches the pipe with `pShareAction->getSharePipe()` and makes the call only when that pipe is not null. Afterward it deletes the delegate and erases its entry from the tracking map. In the code, `it` is the map iterator for the share action and `it->second` is the delegate.

```cpp
IZoomVideoSDKRawDataPipe* sharePipe = pShareAction->getSharePipe();
if (sharePipe) {
    sharePipe->unSubscribe(it->second);
}

delete it->second;
shareDataDelegates_.erase(it);
```